**`budget_reached` is reached thread by thread**

`budget_reached` is the stop reason for work paused by a session budget, the hard dollar cap in Claude Managed Agents (beta). A multiagent session shares one such budget among its threads, but the threads do not all stop at the same instant. Each pauses independently as the shared cap is reached. It is therefore normal for one thread to be paused at `budget_reached` while another is still completing the model request it had in flight.